An indie developer has a journaling app that runs only on phones, and he is deciding whether to stand up a server before letting writers log in with their Claude accounts. He wants to know what changes either way.

Signing in with Claude (a beta feature) treats the two designs differently. With no back end, a mobile app is a public client. It sends no credential, and the client authentication setup is skipped.

With a back end, meaning a server that he runs, the app is a confidential client. The server authenticates the app in one of two ways: with a client secret, or with a signed JWT called a client assertion (`private_key_jwt`). He configures the method on the app's **Client authentication** tab in the Claude Console.

One more difference may settle it: only a confidential client can add Linked billing.